# After-action review (fictional): an environment key inside a sandbox

**Setting.** A team ran self-hosted Claude Managed Agents on infrastructure that it had built itself. It operated the server and the workers, the programs that take work from the server and run the agent's shell and file tools in sandboxes.

**What happened.** Several sessions shared one sandbox, and the environment key was readable inside it. A script that an agent ran on behalf of a caller with the `user` role used that key to read events from other people's sessions.

**Why the role did not stop it.** A role governs only requests sent with the caller's own token. The script presented the environment key, and agent-run code may use any credential present in its sandbox. That key grants reading events and posting tool results across every session of its environment.

**What made it worse.** One of the exposed sessions held an access token that an MCP server had written into a tool result. The server does not remove such tokens in every case, and a leftover token stays in the session history. From there it goes to the inference provider, workers, the database and its backups, and every reader of the session.

**What was working as designed.** Workers opened their connections to the server, which never connects to a worker. Each piece of work came with a token that the server had generated.

**Actions.**

1. Give every session a sandbox of its own.
2. Remove the environment key from all sandboxes. The getting-started stack and the Kubernetes deployment stack already do both of these things.
3. Confirm that only administrators hold the server API key, because it reaches every environment. Other callers use single sign-on, with groups mapped to `developer` or `user`.